Before writing any code, a developer for a public library sketches the plumbing for a catalog assistant: notice when Claude wants to search for a title, run the search, package the outcome, send it back, try again after failures, and repeat until there is an answer. The sketch is longer than the search function itself.

The tool runner in Anthropic's SDK covers that plumbing. On the Claude Messages API, a response with `stop_reason` set to `tool_use` means Claude is calling a tool and the application must return the result. The tool runner executes tools automatically and manages the `tool_use` loop, result formatting and retries. For most use cases it is simpler than a hand-written loop and takes much less code. One limit matters when choosing: the tool runner does not support async tools, which need a dedicated async tool loop.